**Q: Each workspace owns one telemetry destination, right?**

I've been picturing a one-to-one pairing in the Claude API, but two of our collectors seem to be receiving spans from the same workspace. Is that a bug?

**A:** That can be the expected behavior, because the pairing isn't one-to-one. In the Claude API, a telemetry destination (an OTLP/HTTP endpoint that receives exported OpenTelemetry spans) belongs to the organization, not to a workspace. Each destination specifies which workspaces it covers, and a workspace's spans are sent to every enabled destination covering it. If two enabled destinations both cover your workspace, both receive its spans. To check, call `GET /v1/organizations/telemetry_destinations/{destination_id}` for each one and compare the `state` and `workspaces` fields.